**How to work through the last part of "Claude with Amazon Bedrock"**

These steps are for a learner who has taken the Retrieval Augmented Generation quiz, quiz 5 of the 8 in the Claude Academy course "Claude with Amazon Bedrock", and who wants to finish the course in order.

1. Continue to the next lesson, "Extended thinking", which opens the "Features of Claude" module.
2. Take the rest of that module: image support, PDF support and citations, followed by two caching lessons, "Prompt caching" and "Rules of prompt caching".
3. Answer the quiz on features of Claude.
4. Work through the module on Model Context Protocol (MCP), the open standard, and take its quiz.
5. Start the Agents module with "Claude Code in action". The lessons after it are "Enhancements with MCP servers", "Parallelizing Claude Code" and "Automated debugging".
6. Finish Agents with "Computer Use", "How Computer Use works" and "Qualities of agents". No separate Agents quiz is listed.
7. Take the final assessment quiz, which counts as one of the course's eight quizzes.

The completion badge that the course offers is the last item in its outline, after the final assessment. For a later review of a single topic, prompt caching, citations and extended thinking are under "Features of Claude", while Claude Code and Computer Use are under Agents.